**Q: Will our audit logs show when an employee edits what Claude remembers about them?**

No. In Claude's legacy memory experience, still used by a small number of Team and Enterprise organizations, individual user memory edits are not logged.

Audit logging is available on Enterprise plans only, so it doesn't apply to Team plans. On Enterprise, the system logs when owners enable or disable org-level memory toggles, such as the organization-wide "Generate memory from chat history" toggle in Organization settings > Capabilities. Standard conversation access logging also applies to the memory synthesis, the summary of key insights that Claude builds from a user's chat history.